**Q: I assume marketing-monday puts the quick wins first and always finds three things for me to do?**

Neither assumption holds. The marketing-monday skill in Anthropic's Small Business plugin calls for exactly three weekly actions, ranked by size of impact rather than by ease. Its reasoning is that the owner can judge what is easy, while only the brief can show what is big. Each action states what to do, the number from the brief that justifies it, and roughly what it is worth. If the honest answer is that nothing needs to change, the skill says to say that: "A brief that manufactures three actions every week trains the owner to ignore all of them."